**A list of "untagged" chats that is too long**

Olu, a workspace administrator, wants to remind colleagues who have not categorized their Claude chats. His script lists every chat with nothing in its tag field, and people reply that they did add tags.

The script reads `tags` from the Claude Compliance API's Get chat messages response (`GET /v1/compliance/apps/chats/{claude_chat_id}/messages`). This field maps each tag key's text to its value's text, and it covers only tags set on the chat itself. A project's tags are not included. It is empty (`"tags": {}`) in four cases:

- the chat has no tags
- `deleted_at` is set
- the chat is currently in a project
- the chat's tags aren't served

An empty map therefore doesn't always mean that the chat has none. Olu can skip chats with a non-null `deleted_at` or `project_id`, and the remaining empty results still need cautious wording in his reminder.